**Why there is no fallback to defaults for an invalid config**

Swapping in built-in defaults for a faulty settings file would discard everything its author wrote, including the `denyRead` and `allowRead` read rules and the credential rules. The defaults are a different config, not a weaker version of the same one. For that reason the Anthropic Sandbox Runtime (`srt`) reports an error and exits whenever a settings file is present but empty, unreadable or invalid. This covers `~/.srt-settings.json` and any file passed with `--settings`, and in the `--settings` case a missing file is an error too.